A judge step in the math-proof plugin's `/math-proof:siege` skill gets only one round trip for additional questions. After workers have handled those questions together as a wave, the step is launched one more time with an opening paragraph that directs the judge to read `DIR/extra_q*.answer.md` in the run directory and to finish without asking more. Should the relaunched step write another set of files anyway, they stay on disk and no worker answers them. The skill's term for these questions is extra queries.